# Runbook Review: Cleaning Up Claude Platform Workspaces

A team's provisioning job began failing with a `400` error and the message `Workspace limit reached`. An engineer proposed this cleanup runbook for the organization's workspaces:

```text
1. Call List Workspaces to build a full inventory.
2. Rename every workspace with Update Workspace to add a team prefix.
3. Archive every workspace that no admin remembers creating.
4. Retry the create request.
```

**On the diagnosis.** The error means that the organization has reached its workspace maximum, which is 1,000 by default. Archiving is a sound way to make room, since archived workspaces fall outside the count. The default workspace, which every organization has, isn't counted either.

**On step 1.** A plain call will not produce a full inventory. List Workspaces returns the default workspace only when the request includes `include_default=true`. Without it, the inventory can't explain the default workspace's ID when it turns up in an `anthropic-workspace-id` response header or in the `scope` field of a Developer API key scoped to that workspace.

**On step 2.** Once the default workspace is in the list, this step fails on it. Get Workspace and Update Workspace both take its ID, but Update Workspace rejects a new name for it. Exclude it from the rename.

**On step 3.** This rule is dangerous. The Claude Code workspace is created automatically by Anthropic, so no admin will remember making it. Archiving it disables Claude Code sign-in through Console billing across the whole organization. The runbook needs an explicit exception, plus one for the default workspace, which cannot be archived.

**On step 4.** Add a fallback. If all 1,000 workspaces are in real use, contact the account team for more.